**Q: I'd love to show people a few starter questions in my Windows Zoom app so they aren't staring at an empty box when AI Companion's Q&A turns on. Does the Meeting SDK suggest any, or must I write my own?**

The Zoom Meeting SDK for Windows supplies suggestions. Once AI Query is active, `onQueryStateStarted` gives you an `IMeetingSendQueryHandler`, and its `GetDefaultQueryQuestions()` method returns suggested questions as an `IList<const zchar_t*>*`. Null-check the list, then loop over it with `GetCount()` and `GetItem(i)` and show each string in your UI.

```cpp
void onQueryStateStarted(IMeetingSendQueryHandler* pHandler) override {
    if (pHandler) {
        IList<const zchar_t*>* defaultQuestions =
            pHandler->GetDefaultQueryQuestions();
        if (defaultQuestions) {
            for (int i = 0; i < defaultQuestions->GetCount(); i++) {
                const zchar_t* question = defaultQuestions->GetItem(i);
                // Display in UI
            }
        }
    }
}
```